A school business officer wants next year's budget workbook overhauled across a dozen tabs. Her first idea is to open the only version she has and tell Claude in Excel to "fix everything up."

Two best practices for Claude for Excel, the Excel add-in, point her elsewhere. The first is to start with a trusted copy of the workbook before asking Claude to edit widely. The second is to be specific about what should be changed.

So she starts from a trusted copy and replaces the vague request with precise ones. A well-formed prompt names the target and the change, in the style of "Change the discount rate to 8% and update dependent calculations" or "Find the source of the #REF! error in the summary tab." Claude updates values while keeping formula relationships intact, and she reviews the changes before finalizing.